**Code review: a model allowlist for interleaved thinking on Microsoft Foundry (hosted on Azure)**

The pull request adds a Python constant that an internal agent uses to decide which models it can expect to reason between tool calls, the Claude feature called interleaved thinking. The agent calls the Messages API on Microsoft Foundry (hosted on Azure).

```python
INTERLEAVING_MODELS = [
    "Claude Fable 5.1",
    "Claude Opus 5.6",
    "Claude Opus 5.5",
    "Claude Sonnet 4.6",
    "Claude Opus 4.5",
    "Claude Haiku 4.5",
]
```

**Comment 1.** Four entries appear to come from the list for the other Foundry variant. Claude Fable 5.1, Claude Opus 5.6, Claude Sonnet 4.6 and Claude Opus 4.5 are listed for interleaved thinking on Microsoft Foundry (hosted on Anthropic), not on the Azure-hosted one. The same goes for every other Claude Fable model, the Claude Mythos models, Claude Opus 4.7 and Claude Opus 4.6.

**Comment 2.** Claude Haiku 4.5 needs separate handling. It is the single model in beta for this feature on Azure-hosted Foundry. It interleaves only when the request uses extended thinking, which is deprecated, together with the beta header `interleaved-thinking-2025-05-14`. That header is also required for Claude Opus 4.5 on the Messages API, but Claude Opus 4.5 isn't listed for this variant.

**Comment 3.** Six of the seven models with Available status are missing. Suggested replacement:

```python
AVAILABLE = [
    "Claude Opus 5.5",
    "Claude Opus 5",
    "Claude Opus 4.8",
    "Claude Sonnet 5.6",
    "Claude Sonnet 5.5",
    "Claude Sonnet 5",
    "Claude Haiku 5.5",
]
BETA_ONLY = ["Claude Haiku 4.5"]
```

The strings are display names for the team's own lookup, not API model IDs.